The `deposition-prep` skill, part of the litigation-legal plugin in Anthropic's claude-for-legal GitHub repository, builds a deposition outline for a witness. It begins by instructing Claude to load the plugin's configuration file:

`~/.claude/plugins/config/claude-for-legal/litigation-legal/CLAUDE.md`

Two things come from that file. One is the case theory, which consists of the theory itself, the pivot fact (the fact the case turns on), and the key facts for and against. The other is the eDiscovery platform in use, from which the witness's documents are later pulled.